# Schema proposal: a download queue that remembers where each ID came from

**Purpose.** An exporter for a Claude Enterprise organization collects IDs from the Compliance API and fetches the content later. Files and chat artifacts have no listing of their own. Their IDs appear in the `files`, `generated_files` and `artifacts` arrays of chat messages or, for project-level uploads, in the project attachments endpoint. The one exception is what List code artifacts returns, such as Claude Docs documents.

**Columns.** Each queue row stores `origin`, `ref` and `want`, because the right endpoint depends on the ID's origin and on whether content or only metadata is needed.

| `origin` | `ref` holds | `want` = content | `want` = metadata |
| --- | --- | --- | --- |
| `files` or `project_file` | the ID | Download file content | Get file metadata |
| `generated_files` | the ID | Download a Claude-generated file | Get generated-file metadata |
| `artifacts` | the `version_id` | Download artifact content | Get artifact metadata |
| `project_doc` | the ID | Get project document content (plain text) | Get project document metadata |

**Why not route on the prefix?** A `generated_files` array can mix prefixes, and both generated-file endpoints accept every ID in it. Routing therefore uses `origin`:

```python
SEGMENT = {"files": "files", "generated_files": "generated-files"}

def chat_file_url(origin, ref):
    base = "https://api.anthropic.com/v1/compliance/apps/chats"
    return f"{base}/{SEGMENT[origin]}/{ref}/content"
```

Requests to these URLs carry the Compliance Access Key in `x-api-key` and the header `anthropic-version: 2026-10-21`.

**Artifact rows.** An artifact is a versioned document that the assistant wrote or updated. Its `id` stays the same across revisions, while every new version receives its own `version_id`. The queue holds one row per `version_id`, read from the assistant message's `artifacts` array. The stable `id` is kept only for grouping, since the artifact endpoints do not take it.